**Q: How do I see the change history for a memory store in Anthropic's API?**

Anthropic's beta API keeps that history as memory versions, each of which records one change made to a memory. To list the versions belonging to a memory store, send a GET request to the store's `memory_versions` path:

```
GET /v1/memory_stores/{memory_store_id}/memory_versions
```

Put the ID of the store you want to inspect in place of `{memory_store_id}`. That is the only identifier in the path, since the list is scoped to the store as a whole. The operation is named List Memory Versions, and it is part of the beta API for memory stores.